**Q: I only need one small setting in a brand-new Claude Code `managed-settings.json`. It has nothing to do with sandboxing, so it can't affect our Claude Desktop on third-party policy, can it?**

It can. If you create a machine's first Claude Code managed settings without setting `parentSettingsBehavior` to `"merge"`, Claude Code by default ignores the managed policy values that Claude Desktop supplies, such as the sandbox limits and the allowed MCP servers. A file with a single unrelated key is enough to trigger this. So for first-time settings on a Claude Desktop on third-party (3P) machine, add your key and also include:

```json
"parentSettingsBehavior": "merge"
```

If the machine already had managed settings, leave `parentSettingsBehavior` as you found it.